**My fallback test passed. Is the model switch safe?**

*I ran a conversation on Claude Fable 5.2, sent the next turn to Claude Fable 5.1, and got no error. Can I assume everything carried over?*

A clean response doesn't prove that. Going back from Claude Fable 5.2 to Claude Fable 5.1 is one of the switches that drops the conversation's reasoning, meaning its earlier thinking blocks, and no error is raised when it happens. The same risk exists for some other moves to or from Claude Fable 5.2 or Claude Mythos 5.2. Whether reasoning is kept depends on the specific pair of models, so check which switches preserve it before you move a live conversation in either direction.